Two engineers at a fitness app startup work with different tools. Tomasz uses Claude Code in his terminal, and Ife prefers Cursor. Both have shipped agent-written features that ran fine but missed what the product team asked for, and they want one shared connection that works for either of them.

The Pathmode MCP Server, the server behind the Pathmode plugin in the Claude marketplace, fits their case because it connects Claude Code, Cursor and other AI agents to a product team's Intent Layer, where Pathmode holds the team's intents. Neither engineer has to switch tools. The Pathmode listing states the aim in its own words: agents should "build the right thing, not just any thing." That is the vendor's stated goal, and it matches the mismatch Tomasz and Ife keep running into.